A junior platform engineer is nervous about her first install. A typo in another chart's values was once silently ignored, and she lost an afternoon to it.

The `cma-sandboxes` Helm chart, which installs self-hosted Claude Managed Agents sandboxes on Kubernetes, guards against that. Helm checks the settings file before sending anything to the cluster and stops with a message naming the setting to fix. It refuses:

- an unknown setting, so a misspelled name is an error
- a missing `platform`
- an empty `image.registry`
- one image's digest without the other's (`image.dispatcherDigest` and `image.sandboxDigest`)
- an `egress.cmaServer`, the location of the Claude Managed Agents server, that names no location or more than one
- an empty `egress.clusterCIDRs` unless `egress.clusterIsPrivate` is `true`, so the cluster's API endpoint is never left reachable by omission

With the GKE-only `egress.mode: fqdnGke`, `egress.clusterCIDRs` may stay empty.